Suppose reviewers have left comments on a page you published from Claude Code, and you want Claude to act on them. You can request it in one prompt that includes the link to the artifact, the live page hosted on claude.ai:

```text
Read the comments on https://claude.ai/code/artifact/5fbea6f3-... and make the changes the commenters ask for.
```

Two version conditions apply. The feature starts at Claude Code v2.1.221, and any release older than v2.1.326 depends on feature-flag fetching being turned on for both reading and watching comments.